Catching a wrong turn early is the purpose Anthropic's changelog gives for one of Claude Code's fullscreen-mode features. By Anthropic's account, a user can check Claude's work while it is still in progress, with no need to move to another window or to run `git diff`. What provides this view is the diff panel, toggled with `/diff`, which displays uncommitted changes beside the conversation as Claude edits.